**Manual installation of `create-mcp-app`**

The `create-mcp-app` skill, a folder of instructions and resources that teaches an AI coding agent to scaffold MCP Apps (interactive UI applications for the Model Context Protocol), can be installed by hand in two steps. First, clone the ext-apps repository:

```bash
git clone https://github.com/modelcontextprotocol/ext-apps.git
```

Second, copy the folder `ext-apps/plugins/mcp-apps/skills/create-mcp-app` into the skills directory of the agent you use. That directory differs from agent to agent.